An organization may want to use a third-party app that runs Claude, pay Anthropic directly for that usage, and keep its API key to itself. The Claude Console feature built for this is called linked billing. An administrator, meaning someone who holds the Admin or Billing role, connects the Console organization to the app. Because linked billing is still a beta feature, some apps don't support it yet.